**Fixing "Pass at most one of" in a Ruby application**

After upgrading the Anthropic Ruby SDK to the release for Claude API version `2026-10-21`, client construction may fail with this message:

```text
Pass at most one of `api_key:`, `auth_token:`, `credentials:`, or `config:`. Received `api_key:`, `auth_token:`.
```

The call passed a key and a token together. Older versions tolerated that pair and objected only to `credentials:` with `config:`. Keep the credential you want sent; `nil` values don't count toward the limit.

```ruby
Anthropic::Client.new(api_key: api_key)
```

The exception is an `ArgumentError` from `Anthropic::Client.new`. Platform clients follow separate rules.